The allowed websites list in Claude's **Settings > Capabilities** affects API keys saved for Claude Science plugin sites. If the site is on that list, remove it there so that Claude can use the key you saved. On Team and Enterprise plans, ask an Owner to remove it. After the removal, code outside your plugins may lose access to the site.